Trimming permissions is second nature to an engineer at a board game publisher. Copying a KMS key policy into his own scripts, he finds a statement that grants access to Amazon S3 itself and is tempted to drop it as clutter.

The policy comes from the CloudFormation template for customer-owned storage, the Enterprise Frontier Safeguards (EFS, in beta) option that keeps Sealed Safety Data in your own bucket. It does two jobs. It lets your AWS account administer the key. It also lets Amazon S3 call `kms:GenerateDataKey` for this account and this bucket, so that S3 Inventory can deliver its daily reports.

He should copy the policy intact from the template, which downloads from the **Connect storage** dialog in the Claude Console. **Test setup** doesn't check the key's policy, so he has to compare his copy with the template himself.